Amara, a graduate student, has an agent working on her lab's data pipeline over several days. Each new session starts with no memory of the last one, and she wonders how the work can carry over.

The agent-maintained handoff in the anthropics/cwc-long-running-agents repository gives that job to the agent. It writes its own progress notes and commits to git so the next session picks up cleanly. Two files implement the pattern in Claude Code: `CLAUDE.md` and `hooks/commit-on-stop.sh`. Enforcement is by convention with a hook as backstop, and `commit-on-stop.sh` is the backstop that catches whatever is still uncommitted at session end. If Amara moves to the Agent SDK, the equivalent is a system prompt plus a `Stop` callback.